If your team replaced the built-in roles of self-hosted Claude Managed Agents with an authorization service of its own, callers may gain permissions after the 0.20.0 upgrade that nobody meant to give them, and it can happen silently. The cause is naming: 0.20.0 gives some actions new names and breaks others into narrower actions, while a denial written for an earlier name doesn't carry over. Such a service is known as a policy engine, and it must be updated first, ahead of the server upgrade.